Tools, resources, prompts and notifications are core primitives that Model Context Protocol (MCP) clients and servers work with, and a client also needs a way to discover capabilities and protocol versions. All of this is expressed in messages whose structure and semantics follow a JSON-RPC 2.0 based exchange protocol. The part of MCP that implements that protocol is the data layer.